**What Enterprise admins need to switch on in Claude**

October 15 was the date Anthropic set, in its October 8, 2026 announcement, for Docs, Slides, and Design to become active by default on Claude Enterprise, with admins free to enable them sooner. Two beta features, one for dashboards built from company data and one for animations, start disabled instead. An admin enables them under Organization settings > Artifacts, and they are named Claude Dashboards and Claude Motion.